A junior front-end developer sees a red build ten minutes before a team meeting. She could start rebuilding the failure on her machine, but she doesn't yet know what to look for.

Anthropic's article "Fix software bugs faster with Claude," dated October 28, 2025, recommends starting with Claude.ai, the free web interface, where it says analysis comes from Claude Sonnet 4.5. A first pass over error patterns produces investigation hypotheses before the developer commits to time-intensive debugging. She pastes the stack trace, describes the symptoms and asks a question like the article's examples:

- "Here's a test failure from CI. What could be causing it?"
- "Why might this Redux selector return undefined sometimes?"

According to the article, such questions help validate theories, identify blind spots and prioritize which debugging approaches to try first.